Signing in to a bank again, unlinking one bank and unlinking all banks each begin at the list of linked accounts in Claude's Personal Finance, which is in beta in the US for Pro, Max and Ultra subscribers. How you reach that list depends on the platform. In the iOS and Android apps, a tap on the gear icon brings it up. In a web browser or Claude Desktop, the way in is the three-dot menu ("...") at the top of the Personal Finance page, followed by the item called "Manage linked accounts."